**We pay for the claude.ai Team plan and I have my own Claude Console login. Shouldn't one of those get me an Admin API key?**

Neither does as it stands. The Admin API is available to Claude Console organizations and Claude Enterprise organizations. Organizations on the claude.ai Team plan can't use it, and an individual Claude Console account can't create an Admin API key.

You have two routes. If your company already has a Claude Console organization, use the Admin API with that organization, where creating a Console Admin API key takes the admin role. Otherwise, your individual Console account must first set up an organization on the Organization settings page of the Claude Console, at `platform.claude.com/settings/organization`.